The frontend-design skill (anthropics/claude-plugins-official) holds that "Visual structure is information." Structural devices such as outlines, borders, numbering, eyebrows (labels above headings), dividers and labels are meant to encode useful information about the content, not decorate it. The skill notes that many generic designs use numbered markers like 01 / 02 / 03 and says these are appropriate only if the content actually is a sequence, such as a stepped process or a timeline. It asks for that check before the markers are added.